After an app has sent its own request to toggle Zoom AI Companion features, it learns the outcome from a callback. Approval requires two conditions together in the example from the Zoom plugin, a partner-built plugin in Anthropic's knowledge-work-plugins repository: no timeout and an agreement, written as `!bTimeout && bAgree`. Those two flags arrive alongside a third bool, `bTurnOn`. The Zoom Meeting SDK for Windows passes all three to `onAICompanionFeatureSwitchRequestResponse`:

```cpp
void onAICompanionFeatureSwitchRequestResponse(
    bool bTimeout, bool bAgree, bool bTurnOn) override
```